Customer-managed keys (CMEK) are best attached to a Claude Platform workspace before it serves any traffic. A CMEK is a key you hold in your own key management service, which Anthropic uses to encrypt your data. The reason for the ordering is a delay: on a workspace that already serves traffic, the key can take up to a day to take effect.